**Q: I've been writing API glue code for years. What did hooking tools up to a language model involve before the Model Context Protocol, and what is different now?**

Before the Model Context Protocol (MCP), every application and database required its own custom code to connect with large language models (LLMs). Anthropic's examples are Google Drive, which needed one integration, Slack, which needed another, and Figma, which needed yet another. MCP, an open standard for how LLMs communicate with external systems, replaces that tool-by-tool work with a single, standardized format. The same format is used to connect those tools to Claude and to other AI applications.